**`*BetaMessage` from `RunToCompletion` and its content blocks**

`runner.RunToCompletion(context.Background())` runs the Anthropic Go SDK's beta tool runner until Claude produces its final response, then returns a `*BetaMessage` and an error. The message's `Content` is a `[]BetaContentBlockUnion`. Each element is narrowed with a type switch on `AsAny()` before a field like `Text` is read.

```go
message, err := runner.RunToCompletion(context.Background())
if err != nil {
    log.Fatal(err)
}
for _, block := range message.Content {
    switch block := block.AsAny().(type) {
    case anthropic.BetaTextBlock:
        fmt.Println(block.Text)
    }
}
```